A translation platform runs several background workers, each keeping its own cached copy of a customer's renewal credential. One worker renews at 9:00. Another, holding the old copy, renews at 9:05, and suddenly every Claude API call billed to that customer fails, even from the first worker.

The behavior follows a rule of Claude Platform OAuth (beta). On a `billing:attribution` connection, which bills a customer's Claude organization, each refresh returns a new refresh token that replaces the one sent. If a replaced refresh token is sent again more than 30 seconds later, the connection's tokens are revoked. That covers the current access token too, which is why the first worker's fresh token stopped working.

The platform team can avoid the trigger by keeping one shared record of the latest `refresh_token` per connection, saving the new value right after each refresh, and letting only one worker refresh at a time.